**The `events/poll` response (MCP Events, SEP-3415)**

An `events/poll` response in the MCP Events extension (SEP-3415, Final, created 2026-10-05) holds `resultType: "complete"`, an `events` array, a response-level `cursor`, `truncated`, `hasMore` and `nextPollMs`. Each entry in `events` is an occurrence with `eventId`, `name`, `timestamp` and `data`. An empty array means nothing happened, which is the common case and should be cheap.

```json
{
  "resultType": "complete",
  "events": [
    {
      "eventId": "evt_001",
      "name": "email.received",
      "timestamp": "2026-02-19T15:30:00Z",
      "data": {
        "messageId": "msg_xyz",
        "from": "dsp@anthropic.com",
        "subject": "MCP spec review",
        "receivedAt": "2026-02-19T15:29:58Z"
      }
    }
  ],
  "cursor": "historyId_99842",
  "truncated": false,
  "hasMore": false,
  "nextPollMs": 30000
}
```